A law student drilling flashcards needs to know which rules are shaky and which are solid. One approach is to have the tool mark its doubts inside the text, so that a flagged card signals uncertainty and a clean card signals confidence. That signal is lopsided: a flag deserves more trust than silence does, and sources should be checked ahead of an exam even for unmarked material. Inline confidence markers work this way in the content-generating skills of the law-student plugin, part of Anthropic's claude-for-legal repository on GitHub, according to its README.